**If the API clears old tool results, do I have to delete them from my own messages list too?**

No. Context editing, a beta Claude API feature enabled with the `context-management-2025-06-27` header, selectively clears content such as old tool results or thinking blocks. With its server-side strategies, the API makes those edits itself, before the prompt reaches Claude. Your application holds on to the complete conversation history exactly as it was, with nothing removed. There is no synchronization step: you don't have to reproduce the edited version in your local copy. Keep your full history and send it with the `context_management` configuration, and the clearing happens on the server.